**Briefing: the Accounts tag of the Zoom Accounts API**

*Where the list comes from.* The inventory used here is `references/accounts.md`, a file in the rest-api skill of the Zoom plugin. That plugin is partner-built for Claude and is stored in anthropics/knowledge-work-plugins, an Anthropic repository on GitHub. The file presents itself as the authoritative endpoint inventory for this product area. It mirrors Zoom's official API Hub OpenAPI document, whose `paths` object is used to generate the listed methods and paths.

*Where the tag fits.* Accounts is one of 6 tags (named groups of operations) and holds 11 of the API's 59 operations, which are spread over 46 path templates. Dashboards is larger, with 26 operations. The other four tags are smaller: Roles has 8, Data Requests and Information Barriers have 5 each, and Survey Management has 4.

*Ownership.* The account owner is updated with `PUT /accounts/{accountId}/owner`, whose operation ID is `UpdateTheAccountOwner`. It is the only `PUT` among the tag's 11 operations.

*Domains.* Two `GET` operations return domains. `accountManagedDomain` reads managed domains from `/accounts/{accountId}/managed_domains`, and `accountTrustedDomain` reads trusted domains from `/accounts/{accountId}/trusted_domains`.

*Settings.* The path `/accounts/{accountId}/settings` serves both `accountSettings` (`GET`) and `accountSettingsUpdate` (`PATCH`). Locked settings have a separate path, `/accounts/{accountId}/lock_settings`, where `getAccountLockSettings` reads them with `GET` and `UpdateLockedSettings` changes them with `PATCH`.

*The rest.* The four remaining operations in the tag handle webinar registration settings and virtual background files.